The benchmark comparisons in Anthropic's "Optimizing for cost and intelligence" guide for Claude Platform are meant as guidance, and Anthropic advises developers to confirm them on their own tasks. Many of the benchmarks are public, so models might have seen the tasks in training, which can move scores and costs by different amounts across models and settings. A result in the guide suggests what to try, and a test on the developer's workload checks whether it holds.